The webhook-driven wake pattern for a Claude Managed Agents self-hosted sandbox (an environment whose tools run on your own infrastructure) has four steps, shown here with Python SDK names:

1. Register a webhook for the `session.status_run_started` event.
2. Verify each delivery with `client.beta.webhooks.unwrap()`.
3. Drain the work queue with `client.beta.environments.work.poller()`, meaning claim items until none remain.
4. Pass every claimed work item to `handle_item()`, which services one already-claimed item without polling.